An administrator at a small manufacturer is setting up new laptops with Claude Desktop on 3P and wants Claude's safety review to know about the ticket tracker. The laptops have no other Claude Code managed settings yet.

Claude Code's `autoMode` settings tune the Auto mode classifier, which reviews Claude's actions and blocks those it judges risky. On such a device, this `managed-settings.json` describes the service:

```json
{
  "parentSettingsBehavior": "merge",
  "autoMode": {
    "environment": [
      "$defaults",
      "Key internal services: the ticket tracker at tickets.example.corp"
    ]
  }
}
```

The `parentSettingsBehavior` line has to stay. Without it, Claude Code ignores the managed policy values that Claude Desktop supplies to tasks and Code sessions. The exception is a Code session that gets `code` settings from a Claude apps gateway. The `"$defaults"` entry keeps the built-in `environment` entries alongside the new one.